A month after switching on automatic model selection, a retail chain's IT manager is asked by her VP whether anyone uses it and what it has done to spending. She needs numbers, not impressions.

Claude Enterprise gives admins a place to find them. Alongside Auto, the model router introduced in beta on December 14, 2026, Anthropic added a new page in Analytics showing how Auto is working for the organization. It reports how many members and how many chats use Auto, and which models handle those chats (Auto chooses among Claude Haiku 5.5, Sonnet 5.5 and Opus 5.5). It also shows how usage and spend have changed since Auto was enabled. That covers the VP's questions directly: adoption, model mix, and the before-and-after on cost.